**Q: My card is on the small side, and the Binder Gauntlet run keeps running out of GPU memory or crawling. Any way to make it fit?**

The guide for Binder Gauntlet, the miniprotein binder design skill in anthropics/life-sciences, traces this to two likely causes: several tools loaded at once, or batch sizes that suit a larger card. It suggests three changes. First, add the GPU's memory to `TOOLS.md`, the file where you tell Claude how to call each tool on your machine. Second, run one tool per run, and do the batching inside that run. Third, on small cards, drop the largest structure predictor from the in-session screen and use it only for the held-out check, where a predictor kept out of that screen gives its verdict on the designs.